**How `mcp-inspector` parses mode flags**

The `mcp-inspector` launcher, which starts the clients of the MCP Inspector for testing Model Context Protocol (MCP) servers, recognizes mode flags only at the front of the command line. Launcher parsing ends at the first token that isn't `--web`, `--cli` or `--tui`, and everything after it is forwarded to the client unchanged. In the example, the leading `--cli` selects CLI mode and the trailing one reaches `server.js`.

```bash
mcp-inspector --cli node server.js --cli   # mode is CLI; the trailing --cli goes to server.js
```